Diego has three side tasks running under his Claude Code prompt. One is heading in the wrong direction, another needs an extra instruction, and he wants to handle both from the keyboard.

The tasks are forks, subagents that inherit the conversation so far, and they are listed in a panel below the prompt input. The panel responds to these keys:

| Key | Action |
| :- | :- |
| `↑` / `↓` | Move between rows |
| `Enter` | Open the selected fork's transcript and send it follow-up messages |
| `x` | Stop a running fork, or dismiss the row of one that is no longer running |
| `Esc` | Return focus to the prompt input |

Diego selects the wayward fork and presses `x`, then presses `Enter` on the other to message it. On the main session row, or on the row of the fork whose transcript he opened with `Enter`, `x` types into the prompt instead.